Shell exports of Claude Code's LLM gateway variables, such as `ANTHROPIC_BASE_URL` and `ANTHROPIC_AUTH_TOKEN`, apply only to the terminal session where you ran them and to programs started from it. (The gateway is your organization's proxy to the model provider.) An editor launched from the dock or the Start menu won't see them. Adding the same lines to a shell profile, such as `~/.zshrc`, `~/.bashrc`, or the PowerShell `$PROFILE`, carries the values into new terminals.